A 1M-token context window paired with up to 128K output tokens is available on every current version of Claude Fable, so those limits do not separate one Fable model from another. All three versions are Active. To name one in the Claude API, a developer uses its alias as the model ID: Claude Fable 5 is `claude-fable-5`, Claude Fable 5.1 is `claude-fable-5-1`, and Claude Fable 5.2 is `claude-fable-5-2`.